**When Kubernetes restarts a runner that is still starting**

A Claude Code self-hosted runner stays silent on its health port until registration and startup checks are complete. Under the Kubernetes recipe, a runner that hasn't begun serving in roughly 90 seconds gets restarted. That timing comes from the liveness probe, which checks `/healthz` on port 8080 with `initialDelaySeconds: 30` and `periodSeconds: 30`; the readiness probe uses the same endpoint with `initialDelaySeconds: 5` and `periodSeconds: 10`. The fix for liveness failures at startup is a larger liveness `initialDelaySeconds` or a `startupProbe`. Self-hosted environments are a Team and Enterprise public beta.